**Who spoke for Lonely Planet about Claude 2, and what were they after?**

The speaker was Chris Whyde, Senior Vice President of Engineering and Data Science at Lonely Planet, the travel information company. Anthropic quoted Whyde in its August 23, 2023 announcement of Claude 2 on Amazon Bedrock: "We've turned to Claude 2 on Amazon Bedrock to integrate generative AI in a scalable, reliable, and secure way, making it easier than ever for our customers to access our world-class travel content when and how they want." By Whyde's account, the aim was easier customer access to Lonely Planet's travel content.